# How to connect developers to an LLM gateway without managed settings

If your organization runs an LLM gateway (a service that forwards Claude Code requests to your model provider) but has no way to push managed settings to machines, developers can configure Claude Code themselves.

**1. Send each developer four things.**

- The gateway URL.
- A credential that belongs to that developer.
- The name of the variable that holds the credential: `ANTHROPIC_AUTH_TOKEN` when the gateway takes bearer tokens, `ANTHROPIC_API_KEY` when it reads the `x-api-key` header.
- Any conditional variables your setup needs, together with their values.

**2. Have the developer run `claude`.** A session that starts without the login screen is the sign that the configuration is in place. The exception is company sign-in, where developers authenticate with their company accounts (Claude Code v2.1.347 or later). Those developers see **Sign in to your organization's gateway** during first-run setup or after running `/login`.

**3. Answer the key prompt if it appears.** Claude Code may ask once for approval of the key in `ANTHROPIC_API_KEY`. The developer should approve it if it's their developer key for a gateway that reads `x-api-key`.

**4. Run `/status` and open the Status tab.** Look for a base URL line, such as `Anthropic base URL`, showing the gateway address. When that line is missing, the configuration never reached the machine. The `Setting sources` line includes managed settings when the values were distributed that way, so that part of the check matters for managed distribution.